**`claude rm`**

`claude rm` removes a Claude Code background session from the session list. If Claude created a worktree for the session, the command removes that too when it's safe to delete. Claude Code can refuse to delete the session because of its worktree. The conversation transcript isn't removed: it stays on your local machine and remains available through `claude --resume`.

```bash
claude rm <id>
```